**Q: Aren't MCP App iframes in Claude sandboxed from one another? I don't see how BroadcastChannel could cross between them.**

They are sandboxed, but copies from the same connector share an origin. Claude serves all widget iframes belonging to a single connector from the same sandbox origin on `*.claudemcpcontent.com`, and the iframe sandbox includes `allow-same-origin`. As a result, a `BroadcastChannel` opened in one instance reaches every other instance from that connector in the current conversation:

```ts
const channel = new BroadcastChannel("my-app-cart-supersede");
```

One exception affects the reach: setting a fixed `ui.domain` can widen that scope, so don't assume the channel is limited to the current conversation if your app uses one.